**Annotated script: starting a cross-repository job in Claude Managed Agents (PHP SDK)**

This setup script opens a session for a change that touches a frontend and a backend. It uses the beta Managed Agents API and assumes that `$agent`, `$environment` and `$vault` already exist. A session is a run of the agent, and its resources are the items mounted for it.

```php
$resources = [                                                // (a)
    [
        'type' => 'github_repository',
        'url' => 'https://github.com/org/frontend',
        'mount_path' => '/workspace/frontend',                // (b)
        'authorization_token' => 'ghp_your_github_token',     // (c)
    ],
    [
        'type' => 'github_repository',
        'url' => 'https://github.com/org/backend',
        'mount_path' => '/workspace/backend',
        'authorization_token' => 'ghp_your_github_token',
    ],
];

$session = $client->beta->sessions->create(
    agent: $agent->id,
    environmentID: $environment->id,
    asyncTools: ['type' => 'enabled'],
    vaultIDs: [$vault->id],                                   // (d)
    resources: $resources,
);

$listed = $client->beta->sessions->resources->list($session->id);
foreach ($listed->data as $entry) {                           // (e)
    if ($entry->type === 'memory_store') continue;
    echo "{$entry->id} {$entry->type}\n";
}
```

(a) Each repository is one entry of type `github_repository`, described by `url`, `mount_path` and `authorization_token`. A task spanning several codebases lists several entries, and a single-repository job lists one.

(b) `mount_path` is the path at which that repository is mounted for the session. A lone `https://github.com/org/repo` might use `/workspace/repo`.

(c) The token field appears in every entry. Repeating one token value across entries, as this script does, is fine.

(d) The vault, a credential store, holds the credential for the GitHub MCP server. It is passed alongside `resources`, and the repository entries still carry their own tokens.

(e) Resource IDs are read from the `data` array of the list result. The loop skips `memory_store` entries because they have no id. The shortcut `$listed->data[0]->id` yields a repository's ID only when that repository is the first entry.